# Briefing: The Seven Principles Behind Anthropic's comps-analysis Skill

**Subject.** Anthropic's financial-services repository on GitHub includes a skill called comps-analysis, shipped inside the market-researcher plugin. It teaches Claude to build comparable company analyses, which are spreadsheets that benchmark peer companies ("comps") on operating metrics and valuation multiples.

**The principles.** The skill condenses its method into seven rules:

1. Structure drives insight.
2. Less is more.
3. Choose metrics for your question.
4. Statistics show patterns.
5. Transparency beats complexity.
6. Comparability is king.
7. Document your choices.

**Restraint in metrics.** The second and third rules govern the columns of the sheet. In the skill's words, "5-10 metrics that matter beat 20 that don't." Which ones matter depends on what is being asked, because a valuation analysis and an efficiency analysis are different exercises and call for different measures.

**Restraint in peers.** The sixth rule governs the rows. The skill's position is that leaving a company out is better than forcing a bad comp into the group. Its output checklist, which Claude is to run through before delivering the work, backs this up with two checks: every company must be truly comparable, and the data must come from consistent time periods.

**Reuse.** The skill does not treat a finished spreadsheet as a fixed format. It claims that the best comp analyses evolve with each iteration, and it advises three habits to that end: saving templates, learning from feedback, and refining the structure according to what decision-makers actually use.